**I've sent Claude Code maybe six prompts this session, and the diff dialog lumps every change together. Is there any way to see just what one prompt changed?**

Yes. After Claude has edited files, the diff dialog that `/diff` opens in Claude Code's classic renderer gains a `source` picker above the file list. The picker holds one turn view for every prompt of yours that led Claude to edit files, labeled `T1`, `T2`, and so on. Choose one and the dialog shows that turn's edits alone. Choose `Current` to go back to the working tree.

A prompt that produced no file edits doesn't get a turn view, so six prompts can yield fewer than six entries. Turn views are built from Claude's file edits, not from git, so a change made through a shell command shows up only under `Current`.